**Q: Newbie vocabulary check. When a system message is "cleared," does that mean the API deleted it from my conversation? And what is "rendering" here?**

Nothing gets deleted. Both words describe turn-scoped system messages in the Claude Messages API, which are `role: "system"` messages with `clear_at: "next_user_message"`. The feature is in beta and requires the `mid-conversation-system-clear-at-2026-08-21` header.

A message "renders" when the model receives its text. A message is "cleared" when it is still present in your `messages` array but the model no longer receives its text. A turn-scoped message renders while no `user` message follows it and becomes cleared once one does. Because a cleared message remains part of the conversation history, you resend it verbatim on later requests, where it costs no input tokens.